Developers who want to see how an agent can adjust the criteria it reviews against as time passes can find walkthroughs aimed at them in an on-demand claude.com webinar. The webinar page attributes this self-refinement of review criteria to Warp's PR (pull request) review agent, one of the agents demonstrated in "How Warp builds self improving agents on Claude".